**Q: I assumed an app-building plugin like Floot would be limited to Claude Code, since it's about writing code. Do I have to use Claude Code for it?**

You don't. The Floot plugin, which builds and hosts websites and mobile apps using your own Claude subscription, works in three places: Claude, Claude Code and Cowork. Its Claude marketplace listing says so directly: "Works in Claude, Claude Code and Cowork." Claude Code is one supported option, and the other two are named alongside it. The workflow that Floot describes is that you say what you want, Claude writes the code in a Floot project, a live preview updates during the work, and you publish when the result looks right.